**How should Claude work in channels with guests** also governs Slack group DMs that include a guest, in workspaces outside Enterprise Grid. Claude Tag follows the value on the workspace's page or on the **Slack** page. **Restrict**, the default, makes Claude post its guest notice instead of an answer. **Channel only** makes Claude run with channel-only access, and **Full access** lets Claude answer.